During a holiday rush, a PHP gift-registry site that asks Claude for thank-you note ideas hits a few 429 responses. Its developer has configured nothing about failures and wonders which problems the client absorbs before his code ever sees an error.

Out of the box, the Anthropic PHP SDK resends a request up to two times, which makes three attempts counting the original. These failures qualify:

- connection errors
- timeouts
- 408 Request Timeout
- 409 Conflict
- 429 Too Many Requests
- 5xx server errors

His 429s are on the list, so a brief spike may be covered with no extra code. One exception applies: when a response carries an `x-should-retry` header (`true` or `false`), the SDK follows that header instead of the status. To allow more or fewer retries than two, he sets the `maxRetries` request option on the client or on an individual call.